An operations manager at a furniture maker, who is not a lawyer, wants a quick yes on using AI to summarize supplier catalogs. She wonders whether a tool will simply hand her a green light.

The use-case-triage skill in the ai-governance-legal plugin (anthropics/claude-for-legal) puts a gate in front of that result. Before issuing an APPROVED classification, which approves an AI use case for deployment, the skill tells Claude to read `## Who's using this` in the practice profile at `~/.claude/plugins/config/claude-for-legal/ai-governance-legal/CLAUDE.md`. If the Role there is Non-lawyer, Claude is to say: "Approving this use case for deployment has legal consequences. Have you reviewed this with an attorney?"

The instruction is not to proceed past the gate without an explicit yes. CONDITIONAL outputs, which list requirements to meet before proceeding, do not require this gate.